A recruiter tried an early test version of Anthropic's task-handling agent and then set it aside. A colleague mentions that the trial period has ended, and he wonders what is supposed to be different before he gives it another go.

The product is Claude Duet, the proactive agent that checks connected tools like email and calendar, and it left research preview on December 10, 2026. Anthropic said that what it learned shaped the version rolling out that day in four ways. Claude Duet finishes more of the work. It interrupts the user less often. Its integration with other Claude products goes deeper. It also shows the user more of what it is doing. These four points are Anthropic's own account of the release, and they give the recruiter specific things to compare against his earlier experience.